**Why does `'type'` show up twice in the environment config for Claude Managed Agents? I nearly deleted one as a duplicate.**

Keep both, because they sit at different levels of the PHP array:

```php
config: ['type' => 'cloud', 'networking' => ['type' => 'limited', 'allow_package_managers' => true, 'allow_mcp_servers' => true]],
```

The outer `'type' => 'cloud'` sets the type of the environment itself. The inner one belongs to the nested `'networking'` array and sets the networking type, `'limited'` in this case. Next to it are two booleans, `'allow_package_managers'` and `'allow_mcp_servers'`, both `true` here; they go inside `'networking'`, not at the top level. The whole array is the `config:` argument of `$client->beta->environments->create` in the Anthropic PHP SDK.